Content bound for the Claude Files API does not have to sit on disk. A Java application may hold it as an `InputStream` or as a `byte[]` in memory, and either can be uploaded just as a filesystem path can. All three forms are passed to the same builder method in the Anthropic Java SDK (2.56.0 or later, no beta header), `file(...)` on `FileUploadParams.builder()`. The path form looks like this:

```java
FileUploadParams.builder()
    .file(Paths.get("/path/to/doc.pdf"))
    .build();
```